**Seeing API key creation in the compliance activity feed**

The creation of an API key shows up in the Claude Compliance API as an activity that identifies the new key by its tagged ID, held in `api_key_id`. The same entry can add where the key belongs (`scope`) and which identity it acts as (`principal_id` and `principal_type`), but those three fields are optional and may be missing. Among the results of `GET /v1/compliance/activities`, this event has the type `platform_api_key_created`.